Suppose an agent has finished a spreadsheet model and the developer wants to discuss it, or to set a further goal. Claude Managed Agents, in beta, allows both in the same session. The history of the earlier outcome (the rubric-graded target the agent was working toward) is kept, and the session can carry on conversationally or take on a new outcome. These options open up after the final outcome evaluation.